One slide in a planning meeting has to justify a sprint of login work at a camping-gear rental company. The company has a website and a connector in Claude, and renters complain about making yet another account.

The developer proposes signing in with Claude, a Beta Service on Claude Platform, and lists three gains:

- **New users:** people sign up from inside Claude when they add a connector that has a Verified listing.
- **Fewer abandoned sign-ups:** a renter uses a Claude account and doesn't create a separate login.
- **A single login:** one account works from the connector and from the app or website.

The first gain depends on the Verified listing, so the slide should name that condition. It should also note that the beta might not be suitable for production use.